**Troubleshooting dynamic workflow runs in Claude Managed Agents**

Dynamic workflows in Claude Managed Agents let an agent hand a large job to many agents working in phases, in a background workflow run. The entries below cover common points of confusion.

**"The agent does not start a run. Is the feature off for my team?"**
Team access is not the explanation, since dynamic workflows are on for every team. Look at the agent's own setup, which has two parts. One is `workflows: {type: "enabled"}` in the `multiagent` configuration. The other is a system-prompt line that tells the agent when a workflow run should begin. Confirm that both are present. If either was added recently, check the session's agent version too: sessions pin to a version when they are created, so one that was already running keeps the older configuration.

**"My event handler shows nothing about the run."**
Check which event names the handler recognizes. Background runs report through a dedicated family, `workflow_run.*`, and a handler written only for events such as `agent.tool_use` will not match those names.

**"The run costs too much, takes too long or gives weak results."**
Hold off on edits. In dynamic workflows the agent is the author of the workflow, so the plan that ran is one the agent produced and the developer may never have seen. Read that workflow first. The same first step applies to all three goals, whether the run should become cheaper, faster or better, and any change comes after the reading.